**`/steward +` for review bots on GitHub and GitLab**

`/steward +` followed by a name adds a review bot to a Claude Code watch, the ongoing work that Claude does on a pull request or merge request. Use it when Claude skips the bot's comments. The form of the name depends on the host. On GitHub, give the bot's username and leave off `[bot]`. On GitLab, give the username of a project member or of GitLab Duo. A limited watch, which runs in a session that doesn't get `/ship`'s commit and push, doesn't support adding a bot.